**`cargo install` and Rust servers in the MCP Registry**

`cargo install <crate>` is the install step for a Model Context Protocol (MCP) server that its author has published to the MCP Registry as a Cargo (Rust) package. The command puts the compiled binary on PATH in `~/.cargo/bin`. From then on, an MCP client starts the server by calling that binary by its name. The user runs the install a single time rather than on every launch. The MCP Registry is currently in preview, so breaking changes may still occur before general availability.

```bash
cargo install <crate>
```